`force: true` is an option on the work stop endpoint of self-hosted Claude Managed Agents (beta), written `force=True` in Python and `--force` in the `ant` CLI. It marks the work item `stopped` right away, without waiting for the worker to confirm. An in-flight tool call ends no earlier, since the worker still notices the stop at its next heartbeat.

```python
work = client.beta.environments.work.stop(
    os.environ["ANTHROPIC_WORK_ID"],
    environment_id=os.environ["ANTHROPIC_ENVIRONMENT_ID"],
    force=True,
)
```